An IT administrator has been asked to write a short note on what a sales integration can reach once it is added to the company's AI assistant. He checks the tool list for the Outreach plugin in the Claude marketplace and counts 15 tools. Every one of them is named for fetching, getting or searching Outreach data. They cover seven kinds of record: Kaia meetings, emails, sequences, prospects, accounts, opportunities and users. The count breaks down simply. Meetings, emails and sequences have one tool each, such as `fetch_kaia_meetings`, which makes three. Prospects, accounts, opportunities and users have three tools each, such as `account_get_by_id`, which makes twelve. His note reports 15 listed tools, all for retrieval and search.